**Q: Hex codes for the S&P Global funding-digest slide?**

The funding-digest skill in the S&P Global plugin (anthropics/financial-services repository) calls its palette "Monochrome Executive". It assigns these values:

- `FFFFFF` (white) is the slide background.
- `1A1A1A` (near-black) fills the header bar and colors primary text.
- `6B6B6B` (medium gray) is for secondary text such as labels, captions, the footer and date stamps.
- `D0D0D0` (light gray) draws borders and dividers.
- `F5F5F5` (very light gray) fills stat cards and alternating table rows.
- `2B5797` (muted blue) is reserved for the Capital IQ deal links in the table and is the only blue on the slide.